An ops engineer for a restaurant menu-translation service is scripting a change to how prompts and completions get logged. The service runs on Claude Opus 5.6 through Claude Models on Google Cloud (Google managed), and a reviewer asks whether the script could disturb anything else configured for the model.

It could. Request-response logging and data sharing are separate settings, but both are changed with a `setPublisherModelConfig` request, and a request without `updateMask` replaces the model's other settings. Data sharing gives Anthropic access to prompts to Claude Opus 5.6 and its responses, and the model returns a 403 error without it unless the project is approved for zero data retention. To change logging while keeping data sharing on, the script sets `updateMask` to `loggingConfig` in its `setPublisherModelConfig` request.